Empty `thinking` blocks get the same treatment as full ones in a Claude Fable 5.2 tool-use loop: they return to the Messages API unchanged, together with the tool results. A `thinking` block is the content block that holds the model's reasoning. Claude Fable 5.2 can also read such blocks when Claude Opus 4.8 produced them in earlier turns. A conversation that started on `claude-opus-4-8` and is switched to `claude-fable-5-2` keeps that earlier reasoning.